Piano students using a practice-coach app upload a PDF of their sheet music and ask Claude questions like "how should I finger bar 12?" The app also sends the student's level and a short summary of past lessons. In the developer's test set, each case holds only the typed question.

Those cases leave out most of what the app receives. Besides the user message, a request into a Claude flow can carry attached files or images, user metadata or a profile, summarized memory of prior conversations, or a conversation prefix. An eval case must contain every one of these that the entry point, the function or endpoint that produces the answer, actually needs. Here each case becomes the question, the PDF, the student profile and the lesson summary. Items that this flow never consumes, such as a conversation prefix, stay out.